A search like `find . -name "*.py" | xargs grep "pattern"` can match many lines in a big codebase. Passing all of that text back unchanged risks a failed call, since the Claude API refuses an oversized request and will not trim the `tool_result` block to make it fit. Shortening has to happen in the developer's code, after the command runs and before the next request goes out. That duty comes with implementing the Claude bash tool.